**Q: I've seen both 40 million and 50 million quoted as Replit's user count, supposedly from the same Anthropic write-up. Am I right that both numbers are in there?**

Yes, both appear in Anthropic's Replit case study. Its headline figure is "50 million+ users" building software in natural language, and it says Replit's Claude-powered AI agent grew the platform's audience to more than 50 million people building applications without coding skills. Later, where the case study describes outcomes, it says Replit's natural-language platform serves more than 40 million users, even though the heading directly above that passage reads "Software creation at the scale of 50 million users." The case study does not explain the difference. Anyone citing it should know that more than 50 million is the headline number.